# Worked example: turning on replay protection for a federation issuer

An administrator wants tokens from the federation issuer `github-actions` to be usable only once. A federation issuer is an external OIDC identity provider registered in the Claude API, and the setting to change is its `check_jti` boolean. It determines whether the jwt-bearer exchange enforces single use of a token's `jti` identifier.

The administrator calls the beta Update Federation Issuer endpoint, with an `org:admin` OAuth access token stored in `$ORG_ADMIN_TOKEN`:

```bash
curl https://api.anthropic.com/v1/organizations/federation_issuers/fdis_01SDCCSbTxrXDpWc1phhtcfK \
    -H 'Content-Type: application/json' \
    -H 'anthropic-version: 2026-10-21' \
    -H "Authorization: Bearer $ORG_ADMIN_TOKEN" \
    -d '{"check_jti": true}'
```

On success the reply is the `BetaFederationIssuer` object. An excerpt:

```json
{
  "id": "fdis_01SDCCSbTxrXDpWc1phhtcfK",
  "check_jti": true,
  "issuer_url": "https://token.actions.githubusercontent.com",
  "name": "github-actions",
  "type": "federation_issuer"
}
```

The complete object also includes `jwks`, `max_jwt_lifetime_seconds`, `archived_at`, `jwks_polling_disabled_at` and `poll_status`, the last of which groups `consecutive_failures`, `last_fetched_at` and `next_poll_at`.

Now consider two assertions from this issuer. The first carries a `jti` claim, so single-use enforcement covers it. The second has no `jti`. It is still accepted, and nothing limits it to one use, because `check_jti` applies only where the claim exists. The administrator should therefore check that the provider actually puts `jti` in its tokens.

A script wrapping this call also needs a failure path. The general HTTP errors are possible, and so is a 403 response whose body has `error.details.error_code` set to `sandbox_egress_restricted`. Logging that field along with the status shows when this specific error occurred.